# Automatic resumes and per-request middleware edits

Middleware that inserts a timestamp into `System`, or makes most other body edits that vary per request, leads the API to reject resumed requests on an Anthropic Go SDK message thread (beta), because middleware is executed again each time a turn is resumed. This matters when the thread continues early-stopped turns on its own, a behavior enabled by putting `betaresumption.WithResumes` or `ResumeIf` on the client.